# A pairing session on cheap-model turns and Claude's earlier reasoning

Two developers are reviewing a Claude API agent that runs on Claude Fable 5.1 and sends simple turns to an older model that cannot read Fable 5.1's `thinking` blocks.

**Ines:** The older model's responses carry `model_binding_mismatch` entries. Did we corrupt the history?

**Tom:** No. A model switch yields findings in two shapes. In the first, we routed to a model that can't read the thinking, and the API dropped those blocks for that request. In the second, our code edits the history because of the switch, which is an ordinary prefix break and a harness bug. These entries are the first shape.

**Ines:** I could silence them by removing thinking blocks before the handoff, or by rebuilding the history from whatever each model saw.

**Tom:** That converts the first shape into the second. Removing blocks from the middle is reported as `predecessor_missing`, and Fable 5.1 never gets that reasoning back. The API already omits what the current model can't read, so stripping buys nothing.

**Ines:** Then what do we send?

**Tom:** The same `messages` to both models, thinking included. The single exception is leaving out `role: "system"` messages for a model that doesn't accept them. Keep the beta header and `block_binding` too. That object is accepted wherever the `thinking` type allows it, meaning `adaptive` on each model that runs the check.

**Ines:** The cheap turns still run without the newer reasoning.

**Tom:** Right, and that's a product decision. If those turns need the reasoning, the conversation stays on Fable 5.1 and we change models only between conversations. If we need the older model there, we accept the loss. I'll report it as reasoning lost by routing, next to the prefix breaks.